**Cold cache: what does it look like in logs? Does the Ship Your First Managed Agent workshop have an example?**

Yes. INC-2190, a made-up incident dated 2026-03-03 in the seed memory of Anthropic's "Ship Your First Managed Agent" workshop, shows the pattern. A cold cache is one that has been emptied, so lookups must go to the database behind it.

Two signals moved together in that sample. The `cache_hit` log lines dropped to zero, and `sku_stock` queries, normally almost absent, rose to about 1/s and appeared on every request. When hits vanish while the backing database starts receiving queries it rarely sees, the cache has stopped answering. In INC-2190 the cache refilled on its own in about six minutes.